**Q: Windows user. I stored my Claude API key with `setx`, ran `ant` right afterward, and it behaved as if nothing had changed. Did I get the command wrong?**

Probably not. On Windows, the command that stores the key for the `ant` CLI is:

```powershell
setx ANTHROPIC_API_KEY "sk-ant-api03-..."
```

The change takes effect only in a newly opened terminal, so the window where you typed `setx` doesn't have it. Open a new terminal, and `ant` reads the key from the `ANTHROPIC_API_KEY` environment variable there. To check, run `ant auth status` in the new window and see whether the `(active)` credential row is the API key environment variable. The key itself comes from the Claude Console at https://platform.claude.com/keys/api-keys.